**Finish without terms and Cancel: what both buttons keep**

**Finish without terms** and its fallback, **Cancel**, let an approved Claude Platform company leave the Enterprise Frontier Safeguards (EFS, in beta) terms in the Verification Portal and take only the data retention exemption, which permits supported Covered Models (models that require data retention) under Legacy zero data retention. **Cancel** is for when the first button isn't there. Either one preserves the use marked for each organization, and eligible organizations marked **Internal use** get the exemption. Neither creates a new organization. The company can still accept the terms later.